Three worries fill Amara's notebook at the skincare shop she co-owns: which items are close to running out, which customer orders have hit a problem, and how last week's parcels fared in transit. Her fulfillment runs through ShipBob, and she wonders whether Claude can help with any of them.

ShipBob's listing for the ShipBob connector in the Claude marketplace names all three as uses. The first is spotting SKUs (stock keeping units, the individual items a merchant tracks) that are about to stock out. The second is investigating orders in exception. The third is pulling transit breakdowns of last week's shipments.

The connector supports these questions by giving Claude live access to orders, inventory, products and shipments across every channel and fulfillment center on her account. Amara can ask each one as a prompt, for example requesting the SKUs that are about to stock out.